Refusals can leave tool calls that must not run, and they do so in two ways when streaming through Claude's beta tool runner in TypeScript. The refusing turn may stop partway through a tool's input. Alternatively, after a fallback, a turn that ends normally may still carry the refused model's call. Both situations end the runner loop quietly, before execution. They are recognized as `stop_reason === "refusal"` and as `stop_reason === "end_turn"` combined with a `tool_use` block.

```typescript
const leftoverCall =
  message.stop_reason === "end_turn" &&
  message.content.some((b) => b.type === "tool_use");
if (message.stop_reason === "refusal" || leftoverCall) break;
```